To get a draft of a Confidential Information Memorandum (CIM) from Claude, a user of the Investment Banking plugin can describe the company in a prompt. The sample wording in the Claude marketplace listing concerns a healthcare business of mid-market size: "Draft a Confidential Information Memorandum for a mid-market healthcare company". The listing labels this use CIM Builder.